**Zoom RTMS media formats**

Zoom RTMS (Realtime Media Streams) delivers live meeting media in a set format per type, according to the RTMS use-case page of the Zoom plugin in Anthropic's knowledge-work-plugins repository. Audio comes as PCM 16-bit, paired on that page with transcription and analysis. Video comes as H.264, paired with visual AI and recording. Transcripts come as JSON, paired with real-time captions.